**Briefing: trial records under Section 10.9 of the clinical-trial-protocol skill**

Anthropic's anthropics/healthcare repository includes a clinical-trial-protocol skill whose guidance for Section 10.9, Data Handling and Record Keeping, sets out how records are defined, protected and kept.

**Source documents.** These are the original records of clinical findings, observations or activities. Medical records, progress notes, lab reports, imaging reports, ECG printouts, device interrogation reports and study-specific worksheets all qualify. Each must be contemporaneous, original, accurate and complete, legible, signed and dated by whoever performed or recorded the procedure, and traceable to the participant through a subject ID.

**Protection.** Electronic data sits on secure, password-protected servers and is encrypted in storage and in transmission. Access is role-based, with unique user IDs. Audit trails comply with 21 CFR Part 11 and log every entry, modification and deletion with user ID and timestamp. Regular automated backups and a disaster recovery plan are included. Physical records stay in locked cabinets that only authorized site personnel can access.

**What is retained.** The list covers regulatory documents (protocol, amendments, informed consent form versions, institutional review board approvals, FDA correspondence), source documents, electronic or paper case report forms, monitoring reports, safety reports and the final study report.

**For how long.** The skill gives three periods. Under ICH-GCP, the minimum is 2 years after the last approval of a marketing application, or longer per local regulations. For devices, 21 CFR 812.140 sets 2 years after the investigation is terminated or concluded. For drugs, 21 CFR 312.62 sets 2 years after the marketing application is approved or 2 years after the IND (investigational new drug application) is closed. The sponsor specifies the exact period, typically 15-25 years.

**Archiving.** After closure, archiving follows sponsor procedures, and sites learn by notification when destruction is allowed.